**Q: Which FDA meeting does the clinical-trial-protocol-skill say I need, and does it differ for devices and drugs?**

The clinical-trial-protocol-skill, published in Anthropic's anthropics/life-sciences repository, lists an FDA Pre-Submission meeting as required before proceeding with a clinical study, and the form depends on the intervention. For a medical device, the skill names a Q-Submission. For a drug, it names a Pre-IND meeting. The skill generates protocols for both devices and drugs, so the distinction matters to its users. Its disclaimer adds that the preliminary protocol it produces does not substitute for this meeting, whichever of the two types applies.